To make the AI agents on a team more proactive, Anthropic recommends giving them a broad and ambitious goal against which tasks and workstreams can be judged. At Anthropic, choosing that goal is always human work. People debate it, discuss it, write it down and root it in the mission and goals of the business. The goal is called a north star, and setting it is the third lesson in "Building effective human-agent teams," published by Anthropic on June 24, 2026.